The `llm_request` span in Claude Code's OpenTelemetry distributed traces carries a `client_request_id`, the client-generated UUID sent as the `x-client-request-id` header. The span holds the value from the request's final attempt, unless the request was cancelled. The same attribute appears on `api_request` and `api_error` events for first-party API connections.